**Sending a file or pointing to an address**

A developer who wants Claude to look at a picture may have the file at hand or may have a web address for it. The Claude API accepts images in either form. The file's contents can travel inside the message as encoded data, or the message can give the address of the image. The first option is base64 encoding, and the second is a URL to the image.